A tenant administrator at a state transportation agency is about to onboard a new bridge inspector. She wants to know which organization he will land in, but she doesn't want to ask him to sign in just to find out.

Claude for Government has a tool for this on the tenant's Identity and access page: **Preview routing**. She enters the inspector's email address, and the preview shows how he would be routed by the tenant's routing rules, the instructions that place a person in an organization when they match a condition. Running the preview changes nothing.

One limit applies when the address belongs to someone who already has an account. In that case the preview shows only which rule matches the person. It doesn't tell her whether that person would be moved to another organization or refused.